`available_models` is the Claude Office add-in key that overrides the model picker. When it is set, users see exactly the models it lists, in the order listed, and nothing else. Left unset or empty, it leaves the picker unchanged. The key replaces the retired pair `disabled_models` and `additional_models`. Since it works as an override, the value has to name every backend model that users should keep, and a list of only additions or removals is not enough.

```bash
available_models='claude-opus-4-8,claude-sonnet-5'
```